To chart agent sign-ins separately from other traffic, a board game marketplace has been guessing from the length of each incoming token. The guesses are often wrong, and the developer wants a reliable marker.

Workload authorization grants from Claude Managed Agents (beta, available by request) are short-lived JWTs that label themselves. The `typ` header is `oauth-wag+jwt`, and the `platform` claim, set by Anthropic, is `managed_agents`. A decoded example header looks like this:

```json
{
  "alg": "ES256",
  "typ": "oauth-wag+jwt",
  "kid": "key-..."
}
```

Checking `typ` is also one of the required steps before issuing a token. The `kid` identifies the issuer's signing key, and the grant's `alg` must equal that key's `alg`, currently `ES256`; `none` and HMAC algorithms are never accepted. Claude Tag's tokens have a different format and don't pass these checks.